An `@path` reference is a feature of the `ant` CLI, the command-line tool for the Claude API. It consists of an `@` sign followed by a file path, and it makes `ant` inline the contents of that file into a string field of the request. The text that reaches the API in that field is what the file holds, so the developer does not paste it into the command.